Before a workshop on desktop agents, an instructor needs to send attendees a checklist of what to have installed. For the Computer Toolset Quickstart in Anthropic's anthropics/claude-quickstarts repository, besides a VNC server to connect to, the list is short.

Each person needs an Anthropic API key in `ANTHROPIC_API_KEY`, and either Python 3.10+ or Node.js 20+. They also need an Anthropic SDK that includes the computer toolset helpers. In Python that is `anthropic` 2.0 or later, which provides `anthropic.tools.computer`. In TypeScript it is `@anthropic-ai/sdk` 1.0 or later, which provides `@anthropic-ai/sdk/helpers/beta/toolsets`. The project's `requirements.txt` and `package.json` pin these, so the standard install fetches them:

```bash
cd computer-toolset/python
python -m venv .venv && source .venv/bin/activate
pip install -r requirements.txt
```

TypeScript users run `npm install` in `computer-toolset/typescript`.